**Which cloud platforms support OpenTelemetry API tracing for Claude?**

*Planning a deployment, and I need the API-side spans such as Managed Agents turns and server tools.*

API tracing, in which the spans come from the Claude API, is supported on three platforms:

- Claude API
- Claude Platform on AWS
- Claude Models on Google Cloud (Anthropic managed)

The same three apply when you use API tracing together with SDK tracing, the kind that produces spans from the Anthropic SDK. Read the names closely. On Google Cloud, the supported offering is the Anthropic managed one, and Claude Models on Google Cloud (Google managed) is not among the three. On AWS, the supported offering is Claude Platform on AWS, while Amazon Bedrock is not on the API tracing list.